The computer toolset and its predecessor differ in their beta requirements on the Claude API. Both are request shapes for computer use, the client-side tool for desktop control.

| Tool type | Beta needed |
|---|---|
| `computer_toolset_20260801` (computer toolset) | none |
| `computer_20251124` (earlier tool) | `computer-use-2025-11-24` |

Pick one row per request. The two forms can't appear together, so a request that declares the toolset leaves out the `computer_20251124` entry, and the reverse holds as well.